**Q: I came across something called StackHawk API while browsing the Claude marketplace. What does it actually do?**

StackHawk API is a plugin listed in the Claude marketplace, and its job is to query the StackHawk platform API. The listing names three purposes for those queries: security posture reporting, findings analysis, and app management. According to that listing, the plugin also guides agents through three parts of the work, namely authentication, data retrieval, and result presentation. In other words, it is described as covering how an agent signs in to the StackHawk platform API, how it fetches data from it, and how it presents what it found.